Kevin Martin's article "How the Claude Code team uses Artifacts" (December 16, 2026) supplies a starter prompt template for people who have never made an artifact, meaning anything Claude makes for a user, such as a document or dashboard. The template reads:

```
Make an artifact that shows [what you want to see].
```

The bracketed part is a placeholder for the user's own description of the content they want Claude to present.